Two sentences were added to the helper tool's description last week, and an energy consultancy's analysis agent still fans out to more helpers than its building audits require. The agent uses Claude Fable 5.2, and the developer assumed a short description would be enough.

When Claude Fable 5.2 delegates too much, the next step is to say more about what a subagent (a helper agent the model starts) costs in this particular harness. In Anthropic's testing at `high` effort, a longer tool description focused on that cost roughly halved the number of subagents compared with a shorter version.

That result comes from Anthropic's tasks, so the developer should test the change on the consultancy's own audits. The revised description goes into new conversations only, because a stored conversation resumed after `tools` changes can be rejected with a 400 error.